A rise in cost per lead from USD 54 to USD 89 over a single week, followed by advice to pause the campaign, serves as the illustrative wrong answer under the heading "reading two weeks as a trend." The stated reason is that small accounts swing hard from week to week, and reacting to normal variance destroys the ad platform's learning and makes results worse. This example appears in the gotchas file of the ad-manager skill in Anthropic's Small Business plugin, kept in the anthropics/knowledge-work-plugins repository on GitHub.